A project manager needs the comments and embedded pictures from a vendor's Word proposal, and the plain text alone will not do. In the docx skill, a real-world example in Anthropic's guide "How to create Skills," Claude is told that five things require raw XML access: comments, complex formatting, document structure, embedded media and metadata. A .docx file is essentially a ZIP archive of XML files, so the first step is to unpack it with the skill's script:

```bash
python ooxml/scripts/unpack.py <office_file> <output_directory>
```

The first argument is the proposal and the second is the folder that receives its contents. After unpacking, the comments are found in `word/comments.xml` and the images in `word/media/`. Pandoc conversion remains the skill's method for simply reading text.